**Q: I lead a marketing team and keep pestering finance with questions. Did Campfire have any plans to open its AI assistant to people like me who aren't accountants?**

A: Yes, as a roadmap item. Anthropic's case study on Campfire described plans to make Ember AI, the Claude-powered chat interface in Campfire's accounting platform, available to heads of departments on non-finance teams. It named sales, engineering, and marketing as examples. Access was to come through integrations with platforms like Slack, which the case study says is possible because of Ember AI's conversational interface. The case study presented this as a plan extending beyond accounting, and it did not describe the feature as already released.